`Did you mean` is the hint that the Claude Platform Compliance API adds to an unknown query parameter error when the name sent is a near miss, such as brackets in place of a dot or a missing `[]` suffix:

```text
Unknown query parameter: 'created_at[gte]'. Did you mean 'created_at.gte'?
```

The response is a 400 `invalid_request_error` that names the parameter. Any query parameter that the endpoint does not define causes the error, because the Compliance API rejects unrecognized parameters rather than ignoring them.